**Check for added federation workspaces before you apply**

An apply removes Terraform's view of one kind of outside change. If a federation rule was enabled in an additional workspace outside Terraform, the next `terraform apply` with the Anthropic Terraform provider saves the longer `workspace_ids` list in state, and later plans are silent about it. The rule stays enabled in that workspace throughout, and the Compliance API logs the change and its author. A plain plan won't report it even before the apply, so use the refresh-only form:

```bash
terraform plan -refresh-only
```